The dedicated Atlassian account is an account created only for Claude, such as `claude@yourcompany.example.com`, whose API token the Claude Tag **Jira & Confluence** connector uses. It's also the identity that Atlassian records. When Claude Tag fetches a Jira issue or a Confluence page from Atlassian Cloud through the connector, Atlassian's audit log lists that call under the dedicated account.